The "CEO method" is the rule that Audience Strategies applies to every piece of AI-generated content, and its letters stand for Check, Edit, and Own. The company follows it while using Claude to research and write the annual "State of Electronic Music" report. Founder David Boyle explained the position this way: "We stand by everything in the report. If there's a mistake, that's on us, not on AI."